**Claude Tag went quiet without saying so**

A Slack channel where Claude Tag used to chime in may get no unprompted replies after many messages have piled up since Claude last posted, or after a stretch in which Claude neither posted nor was @-mentioned. In either situation Claude may have stopped reading top-level messages and threads it hasn't joined, and it gives no announcement. This behavior belongs to **Respond automatically**, the default choice under **How Claude participates**. Channels attached to on-call are the exception.